A freelance developer is writing a short handover note for a client who runs a public relations firm. The client has asked exactly which functions come with the contact-finding plugin she plans to add to Claude, and the developer wants the names spelled correctly.

The plugin is the Tomba MCP Server, an MCP server that integrates with the Tomba.io API. Its Claude marketplace listing names eleven tools:

```
domain_search
email_finder
email_verifier
email_enrichment
author_finder
linkedin_finder
phone_finder
phone_validator
email_count
similar_finder
technology_finder
```

Four of the names begin with "email" (email_finder, email_verifier, email_enrichment, and email_count), and two begin with "phone" (phone_finder and phone_validator). The remaining five are domain_search, author_finder, linkedin_finder, similar_finder, and technology_finder. The developer copies all eleven into the note as written, in lowercase with underscores.